**About one CI run in a handful fails in teardown with a 400, "cannot delete/archive while running." The test only tears down after the Managed Agents stream reports idle. Is the test wrong?**

The test has a race. In Claude Managed Agents, the SSE event stream emits `session.status_idle` slightly before the session's queryable status catches up. If `sessions.archive()` or `sessions.delete()` lands in that short window, the session still counts as running and the call is rejected, which is why the failure is intermittent.

Add a poll between the idle event and the teardown: call `sessions.retrieve()` (`client.beta.sessions.retrieve(session.id)` in the TypeScript SDK) until `status` is no longer `running`, and clean up after that. An open workflow run is a separate cause of 400s that this poll doesn't cover.